**Architecture decision record: tools for a dependency-upgrade agent on Claude Platform**

**Context.** The agent researches library releases, edits our repositories and checks our internal package registry. Claude Platform offers three tool approaches, which differ in who writes the schema and where the code runs.

**Decision.** Each job gets the approach made for it.

- *Registry lookups* use a user-defined client tool, the choice for custom business logic, internal APIs and proprietary data.
- *Shell commands and file edits* use the Anthropic-schema client tools `bash` and `text_editor`. This category covers standard dev operations, including desktop and browser control.
- *Release research* uses the server-executed tools `web_search` and `web_fetch`. A code sandbox would fall in the same category.

**Consequences.**

Adopting `bash` and `text_editor` does not remove our execution layer, because our application still runs each command and edit. The gain is reliable calling: Anthropic publishes these schemas, and they are trained into Claude.

Research happens in a loop inside Anthropic's infrastructure. Claude searches, reads the results and chooses whether to search again without our service being involved, so one request may stand for several searches, up to that loop's iteration limit.

Mixed turns need explicit handling. Claude may place `web_search` and `bash` in the same group of parallel tool calls. In that case control returns to us before the search runs: `stop_reason` is `"tool_use"`, and the `server_tool_use` block, which records the server tool call, has no result block yet. We execute the shell command and return its `tool_result`, and the API then runs the waiting search.